**Annotated header of a claude-for-manufacturing floor layout**

Each stored floor layout in Anthropic's claude-for-manufacturing plugin has seven header lines, all required. The contract's example for a site called Fairview shows them:

```
- **Layout version:** 1
- **Contract version:** 2
- **Drawing:** fairview-floor-plan.png, sha256 18c963f688f7, received 2026-11-10, 7 machines read, 1 unlabeled shape, legend used no
- **Aspect:** 1.60
- **Read:** clean
- **Zones:** Cell A (0.03,0.06,0.44,0.40); Cell B (0.53,0.06,0.44,0.40); Cell C (0.03,0.54,0.44,0.40); Cell D (0.53,0.54,0.44,0.40)
- **Confirmed by:** plant manager, 2026-11-10
```

**The two version lines** count different things. `Layout version` counts saves: 1 at first, plus 1 each time, with a missing line meaning version 1. `Contract version` identifies the format, which is 2. If that line is absent, the reader assumes version 1 and applies the defaults listed in the contract under *Missing behavior*.

**`Drawing`** serves as provenance only. It gives the file name, the first 12 characters of the file's sha256, the date received, the machines read, the unlabeled shapes, and a yes or no for whether the legend was used.

**`Aspect`** is width divided by height for the drawing, 1.60 here. The schematic holds that ratio at any width.

**`Read`** grades how well the drawing was read, `clean` in this case.

**`Zones`** names each area with a box, written `Name (x,y,w,h)`, and uses `;` between areas. Fairview's four cells have boxes only. An irregular zone may add outline points after its box, in the form `Name (x,y,w,h) [x1,y1 x2,y2 ...]`.

**`Confirmed by`** carries the date and whatever name or role the person typed, here "plant manager". The account is never the origin of this value, and the layout is not saved when it is empty.